`skills/<name>/SKILL.md`, the file that defines a Claude Code skill, accepts these fields in the YAML frontmatter at the top of the file:

```
name, description, when_to_use, argument-hint, arguments,
disable-model-invocation, user-invocable, allowed-tools,
disallowed-tools, model, effort, context, agent, background,
hooks, paths, shell, metadata, license, compatibility
```

Command files in `commands/*.md` are single-file prompts that use the same mechanism as skills. They accept the same frontmatter fields with two exceptions, `name` and `paths`.